**Which enum value makes Anthropic SDK traces include content?**

*New to .NET tracing. Someone told me that there's a "content mode" for Claude's OpenTelemetry traces, but not what it's called in C# or where I set it.*

The value is `OpenTelemetryContentMode.Content`, and the type lives in the `Anthropic.Core` namespace. You set it when you create the client, nested two levels down: the client's `OpenTelemetry` property contains `Traces`, and `Traces` contains `ContentMode`.

```csharp
using Anthropic;
using Anthropic.Core;

AnthropicClient client = new()
{
    OpenTelemetry = new() { Traces = new() { ContentMode = OpenTelemetryContentMode.Content } },
};
```

With that setting, the Anthropic C# SDK records content in this client's traces. To receive the spans, you also need a tracer provider that adds `com.anthropic.sdk.csharp*` with `AddSource`, registered before the first call that should be traced.